# Risk register: `runc` sandboxes in self-hosted Claude Managed Agents

This register is for a team that runs self-hosted Claude Managed Agents on Kubernetes and is considering `runc`, the standard container runtime, for the sandboxes where agents' commands run.

**Risk 1: the kernel is shared.** gVisor and Kata are sandboxed runtimes that separate agents' commands from the node's kernel. `runc` provides no such separation, so an agent that hits a kernel flaw can take control of the node together with all of its pods. *Treatment:* use gVisor or Kata, as Anthropic recommends. Accept `runc` only for nodes that can run neither.

**Risk 2: other pods land on a sandbox node.** `runc` sandboxes need nodes of their own, with no other workloads on them. *Treatment:* apply the taint `cma.anthropic.com/sandbox-node=true:NoSchedule` to every sandbox node, which keeps other pods away.

**Risk 3: sandboxes land beside other workloads.** A RuntimeClass is the Kubernetes object that selects the runtime and nodes for sandbox pods. If its `scheduling` block is removed, sandboxes can run next to the rest of your workloads. *Treatment:* reject any edit to the `runc` RuntimeClass that drops `scheduling`.

**Risk 4: the cluster doesn't qualify.** The `runc` option requires a cluster outside Google Kubernetes Engine (GKE). That cluster must still meet the requirements for other clusters, with the sandboxed runtime as the only exception. *Treatment:* confirm both points before any change, and confirm that `platform` in the sandbox values file is `eks`, `aks`, or `generic`.

Treating risks 2 to 4 leaves risk 1 in place: for as long as sandboxes run under `runc`, agents' commands share the node's kernel.